Lena, a marketing coordinator on a Claude Team plan, once told Claude Cowork it could always use the connector tool that creates campaign tickets. Now it asks again in every task, and the option to approve it for good is gray. Her admin confirms that the organization-wide tool policy permits the tool.

These symptoms point to **Allow "Always allow" for connector tools** being off. On Team and Enterprise plans, this setting is in **Organization settings > Cowork** under **Permissions**, and off is its default. While it is off, "Allow for all tasks" appears grayed out in Cowork's approval dialog, even when organization-wide tool policies allow the tool. Always-allow preferences saved earlier for write tools aren't honored either. Lena approves the tool per task until her organization turns the setting on.